When a meeting has to be chosen from search results on the Zoom MCP server, the strongly preferred approach is to let the user select it explicitly. The Zoom plugin's tool reference, in the anthropics/knowledge-work-plugins repository, records this among its live-schema notes. The preference is stated in the tool description of the read-only hub that fetches one meeting's assets, `get_meeting_assets`.